**`StdioClientTransport` and `McpClient.CreateAsync` (C#)**

`StdioClientTransport` tells a C# Model Context Protocol (MCP) client which command starts the server and sets stdio (standard input and output) as the way to communicate with it. Its options are `Name`, `Command` and `Arguments`. The transport is then passed to `McpClient.CreateAsync()`, which initializes the client. In the example below, `command` and `arguments` hold the program and arguments that launch the server, such as `python` and a script path.

```csharp
var clientTransport = new StdioClientTransport(new()
{
    Name = "Demo Server",
    Command = command,
    Arguments = arguments,
});

await using var mcpClient = await McpClient.CreateAsync(clientTransport);
```